`adapter.load()` is the built-in adapter's loader in the hillclimb eval report tooling for Claude Platform, and it is forgiving about the files it reads from disk. In `results.jsonl`, the identifier of a case may appear under any of three spellings: `prompt_id`, `id` or `case_id`. The hillclimb v2 state schema defines the output that this adapter produces. It is not a list of requirements that the on-disk input has to meet.